"Deploying Claude Enterprise with confidence: The five decisions that shape your rollout" is a course offered by Claude Academy. Its subject is the rollout of Claude Enterprise, framed around five decisions, as the subtitle says. The lessons begin with "Five decisions and the frame" and end with "When a new product arrives". A course quiz and a completion badge come after the last lesson.